**How to reshape report prose under the Clinical Trial Forecast copy-editing prompt**

The copy-editing prompt of Anthropic's Clinical Trial Forecast skill (`prompts/copyedit_section.md` in the skill's folder of anthropics/life-sciences) asks Claude to repair two faults in a part of a trial-forecast report: prose that is too terse, and paragraphs that are walls of text. Its rules can be applied as follows.

1. Split each long paragraph into paragraphs of 2–4 sentences. Each one makes a single point and begins with a plain-language sentence stating what the paragraph establishes.
2. Expand terse fragments and stacked parentheticals into full sentences that explain what the fact means for the forecast. Citations stay in their bracket form at the end of the sentence.
3. Count the comparable numbers in each paragraph. When there are more than three, move them into a table, new or existing, and leave the prose to carry the argument.
4. Put a short paragraph under every table that says what the rows contribute and why they carry their weight. If the input already has one, keep it and make it readable.
5. Write sentences of 12–22 words in the active voice, with one idea each and no filler adverbs. Define each abbreviation once, where it appears.
6. Use bullets, one full sentence apiece, for lists of facts, groundings or options, and reserve prose for places where an argument needs it.
7. Rewrite every "Key findings" bullet as one full sentence of 18–30 words that gives its number and its reason.

Throughout, the structure stays fixed: headings and their levels, tables, figures, captions and equations written as `$$ … $$` are all kept, as are the "Key findings" bullets themselves.